**Worked example: a two-turn conversation with Claude Opus 5.6 in Python**

The Claude Messages API is stateless. Unless you use a message thread, each request has to include the complete conversation so far. This example uses the Anthropic Python SDK and holds that history in a list.

```python
import anthropic

client = anthropic.Anthropic()
messages = []

def send(user_message: str) -> str:
    messages.append({"role": "user", "content": user_message})
    response = client.messages.create(
        model="claude-opus-5-6",
        max_tokens=16000,
        system="You are a helpful assistant.",
        messages=messages,
    )
    assistant_message = next(
        (b.text for b in response.content if b.type == "text"), ""
    )
    messages.append({"role": "assistant", "content": assistant_message})
    return assistant_message

send("My name is Alice.")
print(send("What's my name?"))
```

**First call.** The list begins empty, so the request holds a single entry, the user's "My name is Alice." This satisfies the API's requirement that the opening message have the role `user`. When the response arrives, the `next(...)` expression walks the content blocks, takes the text of the first one of type `"text"`, and falls back to `""` if no such block exists. That string is stored as an `assistant` message.

**Second call.** After the new question is appended, the list has three entries: the introduction, the assistant's reply, and "What's my name?" All three are sent. Claude Opus 5.6 can answer "Alice" because the earlier turn is part of this request's input, resent by the application.